**5xx during a change of scopes: risk and recovery (Linked billing on Claude Platform, beta)**

A 5xx response from a code exchange that changes scopes can leave a Linked billing customer with no connection, because the earlier connection to their Claude organization might already be ended. Until another exchange succeeds, Claude API requests that you bill to that customer are refused. Recover in this order:

1. Have the customer approve once more, using the new scopes.
2. Should that exchange return `invalid_grant`, unlink the customer and have them link again.